**Pinning your current Claude Code version without typing the number**

You don't have to look up a version number to keep a native Claude Code installation from downgrading on the stable channel. Claude Code fills in `minimumVersion` with your current version when you select the stay-on-current-version option that follows switching to stable. That option appears in `/config` under **Auto-update channel**. Using the same menu to go back to latest erases the minimum that was set.